**Three teams plan their custom tool clients for Claude Managed Agents**

A custom tool call in Claude Managed Agents is executed by the developer's application. The SDK session tool runner (Python, TypeScript, Go) automates that work, and the reference custom tool loop (Python, TypeScript) is a starting point for writing it yourself. All three clients below serve real users.

**Catalog team, TypeScript.** Its tools are quick lookups left at `always_allow`, so no call needs approval and the runner fits. The agent uses subagents, which can request lookups at the same time. The runner takes calls one at a time, and these read-only tools can overlap, so the team raises `max_concurrent_calls`.

**Refunds team, Python.** Its `issue_refund` tool is set to `always_ask`. The runner would not spare the team any decisions, because allowing or denying each `ask` remains the job of the team's own event loop. It also acts on the first confirmation a call receives from any sender, so an agent with access to the API credentials could approve its own refund. With approvals involved, the team starts from the reference loop. Switching to `auto` would not change that choice, since `auto` can yield `ask`.

**Rendering team, Python.** A video render takes about ten minutes. The runner allows 325 seconds per call, and `ToolTimeout`, which changes that, belongs to Go. The team builds on the reference loop.

Two more cases came up in planning. A client in any language outside the three has no runner and starts from the reference loop, and a session that starts workflow runs uses a loop that follows runs. The catalog team also confirmed that its tools are safe to repeat, because the runner executes a tool again if the process died while it was running.